**Different prompts and tools for different requests**

One type of request in a Claude application may call for a particular database, while another needs a different API or its own processing steps. The prompts differ too, and output improves when a prompt is designed for its specific use case instead of written generically. Both needs are met when requests are sorted into categories and each category is given its own pipeline. Better output quality and specialized tools are two key benefits of this design, the routing workflow.